`instructions` is a read-only String attribute on each Claude Tag Bundle returned by the `anthropic_beta_claude_tag_bundles` data source in the Anthropic Terraform provider, which is in public beta. It holds instructions for Claude, and these are added to the instructions of every session that can use the Bundle. For a Bundle that has no instructions, the attribute is null.